A developer at a company with conference room video hardware is building a small internal tool. It needs to fetch the code that identifies a participant, and she wants to know which permission to request from Zoom.

The answer is the classic OAuth scope `crc:read:admin`. A scope is a named permission that an app requests, and CRC stands for Conference Room Connector. The classic scopes reference in the oauth skill of the Zoom plugin for Claude (`partner-built/zoom-plugin` in the `anthropics/knowledge-work-plugins` repository) describes this scope as "View and manage CRC configuration". It lists exactly one associated API: Get participant identifier code. The reference draws on developers.zoom.us/docs/integrations/oauth-scopes/.

Since her tool makes that single call, she adds `crc:read:admin` to the app's scopes.